**No forwarding code when the claim and the session share a process**

Some self-hosted Claude Managed Agents (beta) setups need no code for the work item's secret, the per-session credential from Anthropic. The deciding question is whether anything of yours, such as a spawn script or a sandbox launcher, runs after the claim and before the worker. If so, that code has to hand the secret on. If one process does the claiming and the running, it passes the secret itself. Two workers fit that description: the `ant` CLI's `ant beta:worker poll` without `--on-work`, and the SDK's `EnvironmentWorker` started with `run()`, or `Run()` in Go.